**When a gateway can serve search to Claude Desktop**

Pointing Claude Desktop on third-party (3P) at a gateway for inference does not by itself make Web Search available. The gateway has to run the search on its own, implement Anthropic's `web_search` server tool, or forward that tool to a provider that supports it. An organization that already runs a custom gateway can arrange search in the gateway's configuration, and results then come from whichever backend the gateway connects to. That arrangement is named gateway-side search.